`--aws-base-url`, or the variable `ANTHROPIC_AWS_BASE_URL`, overrides the gateway URL when the Anthropic CLI (`ant` 1.42.0 or later) works with Claude Platform on AWS. The general host settings, `--base-url` and `ANTHROPIC_BASE_URL`, go unused there. Two commands also differ on this platform: `ant auth login` doesn't apply, and `ant beta:worker` doesn't read the AWS settings.

```sh
export ANTHROPIC_AWS_BASE_URL="your-gateway-url"
```